One shared `client` object serves the whole Python codebase of a fashion product-description generator. The developer now needs to register retail clients and also send their prompts through the company's Google Cloud project.

Enterprise Frontier Safeguards (EFS, beta) on Claude Models on Google Cloud (Google managed) splits this across two clients. `anthropic.Anthropic()` creates and retrieves the user profiles that identify end customers, while `AnthropicVertex` sends their messages:

```python
import anthropic
from anthropic import AnthropicVertex

project_id = "my-project"
profile_id = "uprof_011CZkZCu8hGbp5mYRQgUmz9"

profiles_client = anthropic.Anthropic()
profile = profiles_client.user_profiles.retrieve(profile_id)

vertex_client = AnthropicVertex(project_id=project_id, region="us")
message = vertex_client.messages.create(
    model="claude-fable-5-2",
    max_tokens=256,
    messages=[{"role": "user", "content": "Hello"}],
    user_profile_id=profile_id,
)
```

`AnthropicVertex` has three requirements. The SDK's Google Cloud support has to be installed, the project ID is the platform's own, and the region must be one where the platform saved a bucket, such as `us`. Messages should go out only once `programs.efs.status` on the profile is `active`.